Vertex AI direct, the connection path on which the Claude for M365 add-in authenticates through Google OAuth and calls Google Cloud Vertex AI itself, requires four domains: `accounts.google.com` for the OAuth consent screen, `oauth2.googleapis.com` for token exchange and refresh, `aiplatform.googleapis.com` as the global inference endpoint, and `<region>-aiplatform.googleapis.com` as the regional endpoint, with `<region>` replaced by the GCP region. When the region is `us` or `eu`, the multi-region inference endpoints `aiplatform.us.rep.googleapis.com` and `aiplatform.eu.rep.googleapis.com` are required as well.